**I never asked for thinking, so why is it in my response?**

*I'm new to this codebase. Our Messages API requests have no `thinking` field, and on Claude Opus 4.8 we never saw thinking content. After moving to Claude Opus 5.6, some responses open with a block of type `thinking`. Did I switch something on by accident?*

You didn't. The two models have different defaults. With Claude Opus 4.8, 4.7, 4.6, 4.5 and 4.1, thinking stays off unless the request asks for it. Claude Opus 5.6 (`claude-opus-5-6`) has thinking on for every request, including requests that omit the `thinking` field.

As a result, any Claude Opus 5.6 response can begin with `thinking` blocks. Have your code pick out content blocks by their `type`, since the first block may not be text.